**Q: When is the Zoom Meeting SDK the right tool?**

Choose it when you must embed a meeting inside your app, or when you need SDK-level control over the experience. Those are the two cases given by the meeting-links guide in the Zoom plugin for Claude, the partner-built plugin in Anthropic's knowledge-work-plugins repository.

The guide sets the Meeting SDK against the `join_url`, Zoom's meeting link. A link suits an app that sends its user off to the Zoom client or Zoom web client and needs no embedded UI. An app whose users have to stay inside it during the meeting falls on the Meeting SDK side of that decision.